**Q: Beyond Claude Code and Cowork, what about the Slack one, Claude Design, and Claude Science? Can my team use those once the HIPAA configuration is applied?**

The Business Associate Agreement (BAA) covers none of the three, and their availability differs. The HIPAA configuration is a Claude Enterprise organization setting that brings Claude Code (local mode) and Cowork (local mode) under the BAA. With it applied:

- **Claude Tag**, the product that works in Slack, is not available, and no setting turns it on.
- **Claude Design** (claude.ai/design) is off until an Owner turns it on in Organization settings.
- **Claude Science**, which is in beta, is also off until an Owner turns it on in Organization settings.

Members who get access to Claude Design or Claude Science must keep protected health information (PHI) out of both.